`cowork_auto_mode_by_default_enabled` identifies a settings update in the Claude Compliance API feed at `GET /v1/compliance/activities`, inside the `updates` array of a `ClaudeOrganizationSettingsUpdated` activity. It records that the organization's "Start new tasks in 'Automatically approve' mode" setting changed. With the setting off, new tasks don't start in that mode by default. With the setting on, or not set at all, Anthropic's default applies, so those two states have the same effect.